For 365 days, Anthropic retains a record with a user's Claude account ID, the Claude Code version, and the time, provided two settings that start off are turned on in an Enterprise Admin Console deployment. The user must be allowed to sign in from Claude Code, and the **Report desktop usage to this organization** switch must be on. What the record documents is a settings download by Claude Code outside Claude Desktop.